**Q: Can I see everywhere I'm signed in to Claude? I've used it on a lot of computers over time and I've lost track.**

Yes. Claude has session management, which lets you view and manage all the devices and browsers where your account is currently logged in. Each of those logins is called a session, and you'll find the list under Settings > Account.

The feature is there to help you stay in control of your account security. If a session looks unfamiliar, you can terminate it directly from the list, and you can do the same for a computer you no longer use. Terminating a session logs that device out of your Claude account, but it does not log it out of Claude Code.